An independent consultant drafts study plans for two clients in the same month: one makes an implantable sensor and the other is testing a tablet. He worries that one drafting tool will mix up the regulatory vocabulary of the two jobs. The Clinical Trial Protocol skill, a Claude Code skill in the Claude for Healthcare plugin of anthropics/healthcare, supports both kinds of product. Medical devices go through the IDE pathway and drugs go through the IND pathway, and the skill uses the regulatory terminology appropriate to each. The distinction is recorded at the start, because step 0 (Initialize) collects whether the intervention is a device or a drug, along with its indication. His sensor draft therefore follows IDE terms and his tablet draft follows IND terms. Both are preliminary protocols without FDA or IRB approval.